Is there a choice to make between giving a tool examples and deferring it? In the Claude API there isn't, because the two are compatible. Take a `get_weather` tool with `defer_loading: true`, which stays out of context until Claude discovers it with tool search. When the discovery happens, the API expands the full definition, and the tool use examples come along in the same expansion. The field that holds those examples is `input_examples`.